**`"code_execution_20260120"` and its matching Go type**

`"code_execution_20260120"` is the caller string placed in a custom tool's `AllowedCallers` for programmatic tool calling on the Claude API. In the Anthropic Go SDK it goes together with `anthropic.CodeExecutionTool20260120Param`, declared in the same `Tools` list through the union variant `OfCodeExecutionTool20260120`. The `20260120` suffix is shared by the string, the type and the variant.

```go
Tools: []anthropic.ToolUnionParam{
    {OfCodeExecutionTool20260120: &anthropic.CodeExecutionTool20260120Param{}},
    {OfTool: &anthropic.ToolParam{
        Name:           "lookup_order",
        InputSchema:    anthropic.ToolInputSchemaParam{Properties: map[string]any{"order_id": map[string]any{"type": "string"}}, Required: []string{"order_id"}},
        AllowedCallers: []string{"code_execution_20260120"},
    }},
},
```